**Our bootstrap server logs show Claude Desktop calling it with no Authorization header at all. Bug?**

That is expected in one situation. When Claude Desktop fetches its configuration from a bootstrap server (the HTTPS endpoint you host to return each user's settings), it identifies itself in one of two ways: with the signed-in user's bearer token, or with request headers that you configured as the admin.

If you configured no headers and the user still needs to sign in, the app's first request arrives with no bearer token. Your server should reply to that request with `401`. Don't return a configuration for it, since the response can contain inference credentials.